"It can't invent links, so why keep a site list?" asks a developer whose recipe-import agent reads food blogs. She plans to delete the list.

She should keep it. In Claude Managed Agents (beta), `web_fetch` opens only URLs already seen in the session, which reduces the chance that injected text, such as instructions planted in a blog post, builds a URL carrying private data. The rule does not close every path: end-user text, search results, fetched pages and custom tool results can all add URLs. So `allowed_domains` on `web_fetch` stays set to the sites the agent needs.

That list does not limit `bash`. For that, she sets the environment's `networking.type` to `limited`, with only the needed hosts in `allowed_hosts`. If she also fetches pages through the Messages API, it applies a similar URL rule with a different list of sources.